**I've read about ToolUse and ToolResult parts for Claude on Amazon Bedrock and keep mixing up the sequence. Doesn't my function run first, so Claude has the data up front?**

Your function runs third, not first. In the tool use flow between your server and Claude on Amazon Bedrock, the code pieces come in this order:

1. The **JSON schema**, the description of your tool that you call Claude with.
2. The **ToolUse part**, where Claude requests the tool.
3. The **tool function**, your own code, which runs in response to that request.
4. The **ToolResult part**, which provides the results back to Claude.

Claude first sees the schema and decides whether it needs additional information. The function executes only after the ToolUse part, and its output returns in the ToolResult part.